**Q: Ever since we turned on `allowManagedPermissionRulesOnly`, developers get permission prompts in Claude Code for tools that our internal plugin's skills already approve. Can we get rid of those for our own plugins?**

Yes. A plugin's skills and commands pre-approve tools in their `allowed-tools` frontmatter field, and with `allowManagedPermissionRulesOnly` on, developers can get permission prompts for those tools anyway. To exempt that field in your own marketplace's plugins, declare the marketplace in the managed `extraKnownMarketplaces` setting:

```json
{
  "extraKnownMarketplaces": {
    "your-marketplace": {
      "source": { "source": "github", "repo": "your-org/your-marketplace" }
    }
  }
}
```

If your managed settings also have a `strictKnownMarketplaces` allowlist, it must match this source for Claude Code to register the marketplace.